**Forum thread: "Which model gets my agent out of beta?"**

**Original post.** I define agents in Claude Managed Agents with `"claude-opus-5-6"` in the `model` field. Our infrastructure is on AWS, with a smaller project on Google Cloud. Is agent configuration still beta because the model is recent? Would `"claude-sonnet-4-6"` avoid that, and would I need another header?

**Accepted answer.** Switching models won't change the status. An agent configuration (the versioned bundle of model, system prompt, tools, MCP servers and skills) is in beta on every model, so `claude-sonnet-4-6` and `claude-opus-5-6` are in the same position. Pick the model that suits the agent's work.

The header stays put as well. Agent configurations have exactly one required beta header:

```
managed-agents-2026-04-01
```

Your requests need it with either model ID.

For your AWS workloads there are two routes, Amazon Bedrock and Claude Platform on AWS, and both are Beta. The Google Cloud project can use Claude Models on Google Cloud (Anthropic managed), which is Beta too. Keep in mind that parts of agent setup work differently on Amazon Bedrock, which has its own Managed Agents guide.

**Follow-up from the poster.** Do any of those platforms list a narrower set of models for this feature?

**Reply.** No. Model support for agent configurations reads "All models" on the Claude API, Amazon Bedrock, Claude Platform on AWS, and Claude Models on Google Cloud (Anthropic managed), each with Beta status. The `model` field takes a plain ID string like the one you use now, or an object such as `{"id": "claude-opus-5-6", "speed": "standard", "effort": "high", "inference_geo": "global"}`.